A city library's C# job loops over thousands of reader reviews, sending Claude one request per review to tag its tone. The developer would prefer to hand them over as a group, has imported `Anthropic.Models.Messages`, and still finds no classes for grouped requests.

The Batch API is the part of Claude Platform to use for a group of requests, and the official Anthropic C# SDK gives its types a namespace of their own: `Anthropic.Models.Messages.Batches`. It is nested under the non-beta messages namespace. A C# `using` directive does not import nested namespaces, which explains the missing classes. The job needs a separate line for the batch types:

```csharp
using Anthropic;                         // AnthropicClient
using Anthropic.Models.Messages;         // non-beta message types
using Anthropic.Models.Messages.Batches; // Batch API types
```